Silent degradation is not what happens when a Swift app requests a `@Generable` value from a model that cannot produce structured output. Each `ClaudeModel` in the beta Claude for Foundation Models package (Apple OS 27 betas) declares what it accepts. All the constants compiled into the package support structured output, while a model you declare yourself for another ID has the capabilities you list. When the chosen model's capabilities omit structured output, the package throws `LanguageModelError.unsupportedGenerationGuide`.